`narrative.md` is rewritten one last time at the end of a `/claude-api hillclimb` run, the workflow that iteratively improves a Claude-powered app against a fixed eval. In its final form the status table stays on top. Below it comes an executive summary in four parts: **Recommended change**, **Versus baseline**, **Why trust this**, and **What else was tried**.